**What survives automatic session deletion**

Before agreeing to let idle Claude conversations expire, a newsroom editor named Farid wants to know whether Claude will forget the house style notes it saved, or stop posting the morning digest.

His company is considering the **Retention period for Claude Tag sessions**, an Enterprise plan setting that deletes inactive sessions from Claude's work in Slack, along with their transcripts. The setting doesn't delete these things:

- Slack messages and files
- memory, the notes Claude saves
- artifacts, the pages a session published to claude.ai
- network events
- routines, which are scheduled and run-once tasks
- the ongoing session of a routine that's on

The style notes are memory and the digest is a routine that's on, so both remain. A paused routine is different: if it ran in a deleted session, it may need to be set up again.